**Preserved-thinking baseline: two numbers from one slice**

The baseline in a preserved-thinking migration is recorded before any fix, from a probe run over one test slice of Claude conversations. It has two numbers: the share of conversations with at least one prefix break (an edit to already-sent content that invalidates later `thinking` blocks) and the turn at which each conversation first breaks. The current harness's existing eval score is noted as well, but it counts as clean only if those eval runs got no 400s from the check.